"How Claude uses the apps you allow" is a computer use setting in Claude Desktop. Setting it to "Full control" makes Claude take over the screen while it works, in place of the background windows that are the default on macOS 15 or later. It is in the Computer use section of Settings > Capabilities or, if it isn't there, in Settings > System under This computer. Computer use, which lets Claude operate apps in Claude Cowork and Claude Code, is in beta for Pro, Max, and Ultra plans.